**Q: Another contributor and I are stuck arguing over the design in an MCP pull request. Who breaks the tie, and how long does it take?**

Take it to the Maintainer in scope first. The escalation matrix in SEP-2148 (the MCP Contributor Ladder, created 2026-01-15) routes a technical disagreement in the Model Context Protocol project according to where it happens:

| Where the disagreement occurs | First escalation | Second escalation | Timeline |
| - | - | - | - |
| Pull request | Maintainer in scope | Core Maintainer | 5 business days |
| Working Group (WG) | WG Lead | Core Maintainer | 5 business days |
| Interest Group (IG) | IG Facilitator | Core Maintainer | 5 business days |

In all three settings, the second step is a Core Maintainer.